A museum's education director is tired of typing addresses one by one and would rather paste a single URL into the staff newsletter so that colleagues can join the museum's Claude organization themselves.

That is the invite link, found under Organization settings > Organization and access. Its starting state depends on the plan: it is on by default on Claude Team and off by default on Claude Enterprise. It is not available to organizations that use SSO (single sign-on).

The link carries a cost risk. Once the purchased seats are used up, each new person who joins through it can add a paid seat automatically. If the newsletter reaches more people than the museum has seats, the bill can grow. An organization that must stay inside its seat count should invite by email under Organization settings > Members instead.